**Q: I keep seeing something called Backdrop mentioned alongside Claude Desktop. What is it, and who makes it?**

Backdrop is a plugin listed in the Claude marketplace, and its maker is BasaltLabs. The plugin describes itself as "an open gallery of animated backgrounds for Claude Desktop." In practice, that means a collection of moving backgrounds that you can browse and choose from. The one you choose plays behind your chat in the Code tab of Claude Desktop. You can also add to the gallery's idea of sharing by making a background of your own for free and sharing it.